**OK, I want Claude to write the schema for my tool function. What should I actually type?**

Send Claude your tool function along with Anthropic's tool use documentation as context, and use a prompt along these lines:

"Write a valid JSON schema spec for the purposes of tool calling for this function. Follow the best practices listed in the attached documentation."

The wording doesn't need to match exactly, but both companions to the prompt matter: "this function" refers to the code you pasted, and "the attached documentation" refers to the tool use docs you included. Claude then produces a properly formatted tool schema, the JSON definition that tells Claude what arguments the function expects, and you copy it into your code file.